**`Task` and `Event` in the salesforce-api skill reference**

`Task` is a Salesforce sObject (object type) with two reference fields that differ in scope: `WhoId` points to a Lead or Contact, while `WhatId` points to any object. Its other common fields are `Subject`, `Status`, `Priority`, `ActivityDate`, `OwnerId` and `Description`. `Event` shares `WhoId`, `WhatId` and `OwnerId`, and adds `Subject`, `StartDateTime`, `EndDateTime` and `Location`. Both lists come from the salesforce-api skill reference in the claude-tag-plugins repository.